An unattended run that used to send files to an organization-deployed connector, or save files from it, can stop doing so after an update to Claude Desktop on 3P 19.56994.0 or later. The cause is the approval rule for scheduled tasks: until the user approves, nothing is exchanged with a managed MCP server, apart from files that arrive inside a tool's result. Approving sending doesn't approve saving, and approving saving doesn't approve sending. Tasks created before the update aren't exempt, which is why their users need notice before administrators roll out the new version.